**A release announcement that goes out too early**

Whenever a law firm's developers push an update to the firm's shared drafting plugin in Git, a script sees a new version through the Plugins API and posts "update is live" to staff chat. Lately, lawyers reply that nothing has changed for them.

A change announced on December 18, 2026 can explain it. Git-synced updates to organization-owned plugins can wait for their content scan while members keep the version they have. During that wait, the newest version differs from the served version, which is the one members actually have.

Anthropic told developers to update any Plugins API code that treats the newest version as served. The script should post only when the served version changes. The change was described as reaching organizations gradually, so code that still looks correct in one organization may already be wrong in another.